**Malformed YAML fallback in Agent Skills clients**

The malformed YAML fallback is a retry that an Agent Skills client should consider when parsing `SKILL.md` frontmatter. Skill files written for other clients may hold technically invalid YAML that those clients' parsers happen to accept. The most common problem is an unquoted value containing a colon:

```yaml
# Technically invalid YAML — the colon breaks parsing
description: Use this skill when: the user asks about PDFs
```

The fallback wraps such values in quotes, or converts them to YAML block scalars, and then parses again. It improves cross-client compatibility at minimal cost.